**Q: Our Kubernetes cluster isn't GKE or EKS. I heard that rules out self-hosted sandboxes for Claude Managed Agents. True?**

No, other clusters work too. On a Kubernetes cluster that is neither GKE nor EKS, Claude Managed Agents sandboxes need three things: the upstream Agent Sandbox controller, which manages the sandbox pods; a CNI that enforces NetworkPolicy; and a RuntimeClass for gVisor or another sandboxed runtime.

You tell the `cma-sandboxes` Helm chart which RuntimeClass to use by putting its name in the setting `runtimeClass.name`. For a RuntimeClass that you named `gvisor`, the settings file holds:

```yaml
runtimeClass:
  name: gvisor
```

Install the controller before the chart, with the script `install-agent-sandbox.sh` from the anthropics/anthropic-cli repository.